A high school chemistry teacher finishes a folder of lab-handout instructions for Claude, tries to upload it, and is told the main file is missing, although she can see it sitting there as `skill.md`.

The message is "Could not find SKILL.md in uploaded folder." According to the troubleshooting part of Anthropic's "The Complete Guide to Building Skills for Claude," the cause is that the file is not named exactly SKILL.md. A skill's main file must carry that name, and the name is case-sensitive, so her lowercase version does not match.

The fix has two steps. She renames the file to SKILL.md, then verifies it by listing the folder's contents:

```
ls -la
```

The output should show SKILL.md with that exact capitalization.